Gareth is building a helper for a community theatre's box office using Claude on Amazon Bedrock. His seat-lookup function has a summary of two words, "gets seats", and he wonders how much more he should write about it and what the text should cover.

That summary is the tool description, the `description` in the tool's `toolSpec`, and together with the tool's name it helps Claude understand when to use the tool. A good description explains three things: what the tool does, when to use it, and what it returns. It aims for 3-4 sentences. Gareth rewrites his accordingly: "Looks up the available seats for a performance. Use it when a customer asks whether tickets remain for a given date. It returns the open seat numbers and their prices." He also writes very detailed descriptions for each property in `inputSchema`.